Building an opted-in email list for a Big Cartel shop can involve optional signup forms, inline or popup, along with launch alerts, consent and welcome drafts. If the merchant chooses Poptin, planning its installation is added to that work. All of this is handled by grow-big-cartel-email-signups, a skill in the BigCartel Sales & CRO Skills - Automations.app plugin listed in the Claude marketplace.